To save money, a tax-season bookkeeping helper sends hard questions to one model and easy follow-ups in the same chat to another. Its developer plans to make Claude Fable 5.2 the model for hard questions.

That router needs a review first. Claude Fable 5.2 puts its reasoning in thinking blocks, and most models can't read them, so only some switches carry the reasoning along. The loss can be silent: moving a conversation from Claude Fable 5.2 back to Claude Fable 5.1 drops the blocks without an error.

She should list every model-to-model hop that the router or any fallback can make, then check which ones keep the reasoning. If cost on easy turns is the concern, a lower level of the effort parameter, which controls thinking depth on Claude Fable 5.2, is another option for those turns.